**Q: First time filling in a Claude API cost shortlist. What values go in each cell after the lever's name?**

The shortlist table in a Claude API cost-optimization report has these required columns:

```
Lever | Type (free win / tradeoff) | Savings ceiling | Data source (measured / usage logs / code estimate)
```

`Type` takes one of two values. A free win, such as prompt caching or batch processing, lowers cost without lowering output quality. A tradeoff, such as effort or model choice, exchanges cost for intelligence. `Data source` takes one of three values and says where the figure came from: measured, usage logs or code estimate. `Savings ceiling` is stated in the unit tier that the data supports, so choose the unit according to the evidence you have for that lever.